Sophisticated educational conversations about texts and strict safety standards for young learners had to be achieved together, in the same AI, for comprehension tutoring to be added to one reading product. Anthropic's customer case study says this "required intersecting cutting-edge technology with deep pedagogical expertise." The company that took on the problem was Amira Learning, which uses Claude to power key new features of its Amira reading technology.